# How to turn on Claude Science, by plan

Claude Science, which adds scientific research tools to Claude, is a beta feature that has to be turned on before use. The steps depend on the plan, and the plan must be Pro, Max, Ultra, Team or Enterprise.

## Pro, Max and Ultra

You turn it on yourself:

1. Open claude.ai/science.
2. Select **Turn on Claude Science**.
3. Follow the steps to set it up.

## Team and Enterprise

An Owner acts first, once Claude Science is available for the organization.

**The Owner:**

1. Goes to **Organization settings > Claude Science**.
2. Selects **Set up** and follows the steps.
3. Pauses if set-up asks to turn on the **Chat and Cowork unified** setting. That setting can reach the whole organization, so the Owner checks who will get it before turning it on.

**Each member, after set-up is finished:**

1. Opens claude.ai/science.
2. Selects **Turn on Claude Science**.

Members skip these two steps if an Owner installed Claude Science for them.

## When an eligible plan isn't enough

Two groups can't get Claude Science yet even though their plan qualifies: some Enterprise organizations, and organizations with a data and compliance configuration that isn't supported yet. Organizations that have HIPAA compliance enabled, have zero data retention for Claude Code, or keep **Chat and Cowork unified** off each have their own instructions.